**Which source to allow for Claude's requests**

*Q: For our other vendors we allowlist IP ranges. Can I build an access level from Anthropic's published IP addresses so that Claude Tag's Google Cloud identity connection gets through our VPC Service Controls perimeter?*

That access level won't admit Claude's requests, because they reach your perimeter from inside Google Cloud. Set the ingress rules to allow any source, which is an access level of `*`.

Admitting Anthropic's projects by number is also the wrong approach. The requests come from more than one Google Cloud project that Anthropic owns, and those projects can change without notice. Keep in mind that the rules for acting as a service account and for calling a Google API admit the named identity from any network, so the perimeter doesn't stop someone who steals its credentials.